**Changing the page size of a token usage report**

A token usage report from the Claude API returns 20 rows per page unless the request asks for a different size. Any page size from 1 row up to 1000 rows is allowed on the beta endpoint `GET /v1/organizations/analytics/usage` (Get Token Usage By Dimension). The query parameter that controls it is `limit`. On the cost endpoint, `data` can hold more rows than the page size because `cost_type`/`token_type` fan-out rows are not counted, but those extra rows belong to the cost endpoint alone.

```
GET /v1/organizations/analytics/usage?starting_at=2026-04-01T00:00:00Z&group_by[]=workspace_id&limit=1000
```